The `ask` value of `evaluated_permission` on a Claude Managed Agents tool-use event means the call is paused until a `user.tool_confirmation` event answers it. In a scheduled session, one started by a deployment (beta), no client is streaming events, so nothing answers the call and it waits indefinitely. Separate code has to send the confirmation. That code should deny the call by default and allow it only when the user has supplied a rule that covers it.